**I'm new to this and don't know which on-call settings fit how we handle incidents. Can I just describe our process to Claude?**

Yes. On the Claude Tag on-call setup page at `claude.ai/oncall`, click the **Chat to set up on-call** button. Claude interviews you about how your team runs incidents and then sets up the on-call from your answers.

This is the alternative to working through the setup cards yourself, which cover things like connecting monitoring and alerting tools, granting repositories, and picking Slack channels. On the Team plan any member can run setup, though organization-wide changes save only with the right permission. On the Enterprise plan you need to be an Owner or a Claude Tag admin.